How deeply a new Claude model thinks has been set by something other than `budget_tokens` since February 5, 2026. The replacement dropped its beta header requirement and added Claude Opus 4.6 support on that same day. It had existed in beta since November 24, 2025 for Claude Opus 4.5, where it let developers manage token usage by weighing a more thorough response against a more efficient one. On the Claude API this control is the effort parameter.